# Troubleshooting: Claude Code on native Windows and its shell tools

**Symptom: Claude Code runs commands in PowerShell, and you expected Bash.**
The shell tool depends on Git for Windows. When it is absent, Claude Code sends shell commands through the PowerShell tool. The Bash tool needs Git Bash, and so does the Monitor tool. Install Git for Windows, which provides Git Bash, and Claude Code uses Git Bash for the Bash tool.

**Symptom: Git for Windows is installed, but Claude Code can't find Git Bash.**
Give Claude Code the location of the executable through `CLAUDE_CODE_GIT_BASH_PATH`, in the `env` block of your `settings.json` file:

```json
{
  "env": {
    "CLAUDE_CODE_GIT_BASH_PATH": "C:\\Program Files\\Git\\bin\\bash.exe"
  }
}
```

After editing the file, run this in your shell:

```bash
claude doctor
```

The command does not start a session, and its output is read-only. It reports install health, validation errors in settings files, and warnings with suggested fixes, so it is a useful check on the edit.

**Symptom: Git for Windows is installed, and the PowerShell tool is missing.**
Look at how the session connects. With a claude.ai or Console account, the PowerShell tool is on by default alongside Bash. In Amazon Bedrock, Google Cloud's Agent Platform, and Microsoft Foundry sessions, you enable it with `CLAUDE_CODE_USE_POWERSHELL_TOOL=1`.

**Symptom: Git for Windows is installed, and you don't want the PowerShell tool.**
Set `CLAUDE_CODE_USE_POWERSHELL_TOOL` to `0` to turn it off.